**Two units in tool-result clearing: tool uses and input tokens**

How many tool uses survive a clearing pass is expressed as a count, and how much a pass should clear at minimum is expressed in input tokens. On the Claude API's `clear_tool_uses_20250919` edit, the first setting is `keep` and the second is `clear_at_least`. A value of 6 therefore means six tool uses, and 30,000 means thirty thousand input tokens. In Python:

```python
"keep": {"type": "tool_uses", "value": 6},
"clear_at_least": {"type": "input_tokens", "value": 30_000},
```

Those numbers are demo settings from a Claude Cookbook run that passed `betas=["context-management-2025-06-27", "compact-2026-01-12"]`, not recommended production values.